**Scan codebase and Scan changes compared in the Claude Security plugin**

The `/claude-security` menu of the Claude Security plugin for Claude Code offers three jobs. One, *Suggest patches*, converts a report's findings into patch files. The other two are scans, and they differ in target and in what they report.

| | Scan codebase | Scan changes |
| --- | --- | --- |
| Target | The whole repository, or a scoped part of it | The branch's diff, a pull request's diff (with its branch checked out), or one commit |
| Vendored or installed third-party code | Told to report no finding there, unless pointed at it | A change to such code is still reviewed |

A scan of changes is a security review of the diff. Only flaws that the change takes part in are reported, and the rest are left to a codebase scan. The plugin's README advises `high` effort, effort being how much work the scan does, for a feature-sized change.

A codebase scan treats parts of the tree differently. In a large repository, attention goes to code an attacker can reach, while tests, fixtures and generated code serve as background rather than targets. A dedicated secrets pass still checks fixtures for real committed keys. Third-party code such as `node_modules` or a virtual environment is to be read only to understand the user's own code, unless the user points the scan at it.

When the target is the whole repository, each top-level directory must be either scanned or explicitly set aside with a reason, such as vendored code, generated code or documentation. That accounting is checked before the search begins, and the report's Coverage section names whatever was left out and why.